**Q: I've always assumed more context is better. If I have a huge report, why not paste the whole thing into every Claude API request?**

Sending everything is easy, but it has four serious drawbacks:

- **Length:** prompts have a hard limit, and a long report might not fit.
- **Quality:** very long prompts make Claude less effective, so extra text can work against you.
- **Cost:** a larger prompt is more expensive to process.
- **Speed:** a larger prompt takes longer to process.

Retrieval Augmented Generation (RAG) is the alternative. With RAG, you break the report into chunks ahead of time and include only those relevant to each question. It takes more work to build, since you need a chunking step and a search mechanism.